An online seller of desk lamps, Tomasz, has a photo of his newest lamp with the background already removed. He wants it set against a backdrop, and he also has chores waiting: files at precise dimensions, a change of format, and an overview sheet of the whole shoot.

The ZSky plugin for Claude addresses each of these, according to its Claude marketplace listing. It can place "your product cutout on a backdrop," where the cutout is the user's own product image. The listing also names exact sizes, file conversion, contact sheets (sheets showing many images together) and a reusable brand kit. Tomasz provides the lamp cutout and his other files, and ZSky finishes them. Since the brand kit is described as reusable, he can use it again for later products.